**Forum Thread: "Does Claude learn my repair manuals when I send them?"**

**tomasz_bikes wrote:** My motorcycle shop app pastes manual excerpts into Claude API requests. Does that add them to what the model was trained on? And could the model look things up by itself?

**Accepted answer**

Two different stores of text are getting mixed here. Training data is the large corpus a language model learned from. The context window is the text it can refer back to while producing a reply, often described as working memory. Your excerpts go into the second one. Passing retrieved documents into the context window alongside a query is what retrieval augmented generation (RAG) does, so your app already follows that pattern.

Window size affects how much you can send. With a larger context window, a model can process longer and more complicated prompts. A smaller one might restrict its handling of long prompts, or its coherence as a conversation stretches on, which matters if mechanics keep one chat open through a whole rebuild.

As for lookups, RAG does not require the model to do the retrieving, and in your current setup it doesn't. It can take over that step if you give it tool use and a retrieval function.

**Reply from ines_k**

Since you will probably want parts inventory next, read up on Model Context Protocol (MCP). It is an open protocol that standardizes how applications provide context to large language models. The usual analogy is a USB-C port for AI applications: one unified way of connecting models to different data sources and tools. AI systems that use it can reach external resources in a standard manner and maintain consistent context across interactions.